A shell command can send the user's email address directly or through a script it runs, so Claude Code's privacy mod tests both for the address plus an identity-declaring word like `User-Agent`. For Bash, PowerShell and Monitor, scripts are taken from `command`, leaving out git and gh commands, and none is read when the line only touches files. To bring further tools under this test, the mod has the `shellTools` option. It accepts up to `MOST_NAMED_TOOLS` names, and for those tools a script named anywhere in the input is read.